**Getting a spreadsheet from a prompt in Claude**

A request for a hiring budget or a campaign tracker is often enough for Claude to produce a spreadsheet with tabs, formulas, formatting, and drop-downs. As work continues, Claude makes changes directly in the cells, and every new edit is outlined so it can be tracked. Teammates can be given shared access to the spreadsheet. Anthropic launched this product in beta on November 10, 2026, as Claude Sheets.